**Q: Our team argued about a design and changed course later. Are there cases where Anthropic's enterprise-search plugin is told to leave related results unmerged?**

There are four. The knowledge-synthesis skill of the enterprise-search plugin, in the anthropics/knowledge-work-plugins repository, tells Claude not to deduplicate and to keep results as separate items in these cases:

- The same topic is discussed but reaches different conclusions.
- Different people express different viewpoints.
- The information evolved meaningfully between sources, as with v1 vs v2 of a decision.
- The results represent different time periods.

Your situation touches at least two of these. Under the skill's instructions, colleagues' opposing views stay separate, and so do the original decision and its revision.